**Q: Where's the lower-level queue poller for Managed Agents self-hosted environments? Need Python and TypeScript.**

For Claude Managed Agents self-hosted environments, the mid-level work poller yields claimed work items so that you can dispatch them yourself. The Python SDK exposes it on the client as `client.beta.environments.work.poller`, taking `environment_id`, `environment_key`, `drain`, `block_ms`, `reclaim_older_than_ms` and `auto_stop`. With an `anthropic.AsyncAnthropic` client:

```python
async for work in client.beta.environments.work.poller(
    environment_id=environment_id,
    environment_key=environment_key,
    drain=True,
    block_ms=None,
    reclaim_older_than_ms=2000,
    auto_stop=False,
):
    print(work.id)
```

The TypeScript SDK offers a `WorkPoller` class from its beta helpers path, with camelCase option names:

```typescript
import { WorkPoller } from "@anthropic-ai/sdk/helpers/beta/environments";

const poller = new WorkPoller({ client, environmentId, environmentKey, autoStop: false });
```